`/ultraplan` and other remote-session features in Claude Code began auto-creating a default cloud environment in version 2.1.101, where web setup had previously been required first. The release also adjusted plan mode: the "Refine with Ultraplan" option is hidden when the user's org or auth setup can't reach Claude Code on the web.